**Q: I connected a new MCP server after setting up the privacy-legal plugin. I think there's a way to make the plugin notice without sitting through the interview again. True?**

There is. Run this command from the privacy-legal plugin in Anthropic's claude-for-legal repository:

```
/privacy-legal:cold-start-interview --check-integrations
```

It repeats the availability check for document storage, Slack and scheduled-tasks, then updates the `## Available integrations` section of the plugin's practice profile at `~/.claude/plugins/config/claude-for-legal/privacy-legal/CLAUDE.md`. No interview questions are asked again. The flag is intended for exactly this situation: you have connected or disconnected an MCP (Model Context Protocol) integration and want the plugin to pick up the change without rerunning the full setup.